Omar leads a five-person event planning firm where everyone uses chatbots differently. One planner tells clients when AI helped and another doesn't. A third worries that the team is forgetting how to write proposals unaided. Omar's only rule so far is a sticky note reading "be careful."

He can replace the note through the Claude Academy course "AI Fluency for small businesses," in which learners draft a short, honest AI use policy that fits their business and team. The policy addresses transparency, accountability, and concerns about AI dependency, so both the disclosure disagreement and the third planner's worry have a place in it. Learners also apply the full 4D Framework (Delegation, Description, Discernment, and Diligence) to a real task from their own business operations, which for Omar could be proposal writing.